The stakeholder-update skill from Anthropic's Product Management plugin advises that the Green, Yellow or Red status color in an executive update reflect the writer's genuine assessment, not what the writer thinks executives want to hear. In its words, "Yellow is not a failure — it is good risk management." On risks, the skill says to include only those the writer wants help with and to omit ones already being handled unless executives need to know about them.